A release pipeline that pushes a new version of an existing skill on Claude Platform on AWS sends `POST /v1/skills/{id}/versions`. Granting the pipeline `CreateSkill` does not authorize that call, although something is being created. Likewise, `DeleteSkill` does not authorize pruning an old version with `DELETE /v1/skills/{id}/versions/{version}`. AWS IAM checks one action in the `aws-external-anthropic` namespace for both version operations, and its name is `UpdateSkill`.